# Troubleshooting Managed Agents workflow runs

These entries cover workflow runs in Claude Managed Agents (beta). A workflow is a program that the session's agent writes to run other agents, and a run is one execution of it.

**The run ended `completed`, but part of the output is missing.**
An agent in the run may have failed. After a failure, the server usually runs that agent once more, on a new thread, while the other agents carry on. A second failure is left to the workflow program, which can handle it or let it end the run. When the program handles it, the run can still end `completed`, so that status doesn't prove that every agent succeeded. Tell the agent that the session runs to report what failed.

**The run dealt with a failure in a way you didn't want.**
You can guide how a run does its work, including what it does when an agent fails and how it splits the work. State those preferences to the agent.

**A run appeared that you never approved.**
Look at its `workflow_run.created` event, which arrives as the run starts and shows the run's name, description, and phases (the named stages of the run). If you don't want the run, ask the agent to stop it. The same request is how you stop any run, approved or not.

**The run ended, and the agent hasn't answered.**
Normally the end of a run gives the session's agent a turn to read what the run did. There are cases where that turn comes later or doesn't come. Even when it arrives, an answer isn't the only outcome, because the agent can use the turn to start another run.